"Just decrypt everything, it's simpler," says the network lead at a construction supplier. The developer, who is exposing quoting and inventory tools to Claude, wants to know what the gateway would gain access to under that plan.

With MCP tunnels in Claude Enterprise, a forward proxy that intercepts TLS either exempts the tunnel client or inspects all connections. Inspecting all connections has two consequences. The forward proxy can read both tokens, the connect token and the setup token. It can also send its own requests to your MCP servers, which here are the quoting and inventory servers.

The developer brings those two points to the decision. The alternative is to exempt `elm.relay.anthropic.com` and `maple.relay.anthropic.com` from interception, for the tunnel stack's egress addresses only. Under either choice, the `Authorization` header must stay out of the proxy's logs.